A two-step job, where one request cleans a dataset and the next charts it, needs both requests to share a sandbox. The Claude API's code execution tool starts a new container per request unless you hand back the earlier ID, as in this Python SDK call:

```python
second = client.messages.create(
    model="claude-opus-5-6",
    max_tokens=4096,
    container=first.container.id,
    messages=[{"role": "user", "content": "Chart the data in /tmp/clean.csv"}],
    tools=[{"type": "code_execution_20250825", "name": "code_execution"}],
)
```

Here `first` is a previous response in which Claude ran code. Its top-level `container` object supplies the `id` and an `expires_at` timestamp. The request parameter that receives the ID is also named `container`, and referencing an expired container returns an error.